A large retail organization working with Anthropic, left unnamed in the May 14, 2026 article "How Claude Code works in large codebases," built a skill that connected Claude to its internal analytics platform. The aim was to let business analysts pull performance data without leaving their workflow. Ahead of the broad rollout to the business, the retailer distributed the skill as a plugin, Claude Code's installable package format.